The global endpoint of Claude in Amazon Bedrock provides dynamic routing across all available regions with no pricing premium. It is available for ten models: Claude Fable 5.1, Claude Fable 5, Claude Opus 5.5, Claude Opus 5, Claude Opus 4.8, Claude Opus 4.7, Claude Sonnet 5.5, Claude Sonnet 5, Claude Haiku 5.5, and Claude Haiku 4.5.